**Q: Has Anthropic written anything about how AI coding agents affect its own CI pipeline?**

Yes. On September 14, 2026, Anthropic published an article by Sachin Malhotra titled "Agentic coding is straining CI. Here's how we scaled test impact analysis at Anthropic." CI stands for continuous integration, the automated jobs that test code changes. Malhotra reported that Anthropic's CI job volume increased 25x over six months. That growth strained the company's test impact analysis service, also called its test selection service, which decides which tests run on each change. The team patched the service three times before it found a sustainable solution, which was a full redesign of the service's architecture.